**Entra ID sign-in fails at the token step**

A sign-in that breaks at the token step in Claude Desktop on 3P with Microsoft Foundry calls for a look at the app registration, found in the Microsoft Entra admin center under **App registrations**. Check that one permission has been granted and has received consent: **Azure Cognitive Services**. Deployments that use device-code sign-in have a second thing to verify, which is that the **Allow public client flows** setting is on.